**I want a service manager to keep `claude remote-control` alive. Do its exit codes tell me anything useful?**

They do from Claude Code 2.1.325 onward. When `claude remote-control` stops by itself, it exits with status 4. When it can't register, it exits with status 69. These codes exist so that a service manager can start the process again. One exception matters for your restart rules: single-session runs still exit with status 0 when they stop by themselves, so status 4 won't show up for those.